**Q: Implementing `maxAgeMs` in my MCP Events server. Do I really have to scan a week of events just to return the last five minutes?**

No. SEP-3415 (the MCP Events extension, created 2026-10-05) gives three ways to honor the floor of `now − maxAgeMs`. If your upstream supports time-addressed reads, such as Gmail `after:`, Slack `oldest=` or Kafka `offsetsForTimes`, the server SHOULD seek directly.

Otherwise it MAY replay from `cursor` and discard events whose `timestamp` is older than the floor. When that scan would be prohibitively expensive, as with a week-old cursor and `maxAgeMs: 300000`, the server MAY instead reset to now and return `truncated: true`. The proposal describes this as giving the same client-visible outcome without the wasted scan.